`terraform apply efs.plan` is the last of four commands that create the Cloud Storage buckets for Enterprise Frontier Safeguards (EFS, beta). A platform serving its own customers on Claude models on Google Cloud (Google managed) runs them in this order, once `main.tf` is saved next to the `module` folder:

```bash
gcloud auth application-default login
terraform init
terraform plan -out=efs.plan
terraform apply efs.plan
```